**We connected our Slack Enterprise Grid, but Claude Tag's workspace list endpoint gives me a 404 for one of the Grid's workspaces. Is the connection broken?**

A 404 there does not by itself point to a broken connection. On the Claude API's beta List Slack Workspaces endpoint, `GET /v1/organizations/claude_tag/slack_workspaces`, a workspace that belongs to an Enterprise Grid your organization has connected returns 404 until that workspace is set up. Connecting the Grid and setting up an individual workspace are separate things.

This differs from the general lookup behavior, where passing `slack_workspace_id` for a workspace that is not set up yields an empty `data` array. Code that looks workspaces up should therefore handle both outcomes: an empty list, and a 404 for a Grid workspace awaiting setup.